**Seven kinds of tool, seven placeholders**

Seven types of tool can be connected for people operations work in one of Anthropic's plugins. Calendars, chat and email appear in its files as `~~calendar`, `~~chat` and `~~email`. Applicant tracking and human resources information systems appear as `~~ATS` and `~~HRIS`. The remaining two placeholders contain a space: `~~knowledge base` and `~~compensation data`. Each one represents the product a user has connected for that purpose. Together they make up the connector categories of the `human-resources` plugin in the knowledge-work-plugins repository.